**Rollback drill for an Agent Skill in production**

This exercise checks whether a team can recover when a newly promoted version of a custom Agent Skill, delivered through the Skills API, turns out to be bad. The scenario: the new version of `updating-crm-records` has just failed its evaluations in production.

**Step 1. Name the fallback.** The previous version should have been maintained for this purpose. A team that cannot identify its last known-good version fails the drill here.

**Step 2. Revert immediately.** The response to a version that fails evaluations in production is to return to the last known-good version right away. Diagnosis can follow once agents are back on it.

**Step 3. Inspect the production requests.** Confirm that they pin the Skill to a specific `version`. Without `version`, a request uses the latest one. Production would then follow whatever anyone in the workspace uploads next, including an unfinished fix, with immediate effect.

**Step 4. Confirm the files.** Reviewed Skills should have checksums computed at review, and those checksums are verified at deployment time. If the recovery involves deploying files from the repository, compare them with the checksum recorded for the reviewed Skill.

**Step 5. Trace the change.** The Skill's directory, with its `SKILL.md` and bundled files, lives in Git as a tracked folder. The history shows what changed between the two versions, and the pull request shows how it was reviewed. Signed commits establish the provenance of each change.

**Scoring.** The team passes when it had a fallback ready, production was pinned, the checksums matched, and the change could be traced to a signed commit in the Skill repository.